**`https://api.githubcopilot.com/mcp/`: the server behind branches, commits and pushes**

`https://api.githubcopilot.com/mcp/` is the URL of the GitHub MCP server, a tool server that a Claude Managed Agents (beta) agent connects to for making pull requests. With it, the agent can create branches, commit changes and push them. The agent definition declares the URL without an authentication token and enables its tools with an `mcp_toolset`, as in this Python example:

```python
agent = client.beta.agents.create(
    name="Code Reviewer",
    model="claude-opus-5-6",
    system="You are a code review assistant with access to GitHub.",
    mcp_servers=[
        {
            "type": "url",
            "name": "github",
            "url": "https://api.githubcopilot.com/mcp/",
        },
    ],
    tools=[
        {
            "type": "mcp_toolset",
            "mcp_server_name": "github",
        },
    ],
)
```